A federation rule is the Anthropic resource that decides which GitHub Actions workflow runs can authenticate to the Claude API under Workload Identity Federation (WIF). WIF exchanges a GitHub-signed identity token for a short-lived Anthropic access token. The rule matches against the GitHub token's `sub` claim, which encodes the repository and trigger context, and against other claims such as `repository_owner` and `ref`.